Dana left a corporate compliance department to open her own practice. At her old job the regulatory-legal plugin never showed her anything about separate clients, and now she has several.

She saw nothing before because matter workspaces, the per-client folders in this plugin from Anthropic's claude-for-legal repository, are off by default. In-house users work at practice level only and never see the feature.

Two routes turn it on. Matter workspaces switch on at cold-start, the plugin's first-run interview, for users in private practice. They can also be enabled by editing the `## Matter workspaces` section in the practice-level CLAUDE.md, the file that holds the practice profile. Dana can take either route now that she works in private practice, and after that `/regulatory-legal:matter-workspace` can manage her matters.